**Q: We're archiving our project, and our MCP server has a long list of releases in the MCP Registry. Please tell me I don't have to unpublish them one at a time.**

You don't. The `mcp-publisher status` command has an `--all-versions` flag. Use it with the status `deleted` and the server name, and give no version number:

```bash
mcp-publisher status --status deleted --all-versions --message "Project archived" \
  io.github.my-username/my-server
```

This deletes all versions of `io.github.my-username/my-server`. In the MCP Registry, the `deleted` status hides the server from discovery but keeps the historical record, since server metadata is never permanently removed. Should the project come back, the server can be restored by setting its status to `active` again. The MCP Registry is in preview, so breaking changes or data resets may occur before general availability.